**Worked example: Java support in Claude Code on a Mac**

A developer on macOS maintains a project made of `.java` files and wants code intelligence and refactoring for it inside Claude Code. The plugin that fits is jdtls-lsp, which Anthropic keeps in the `plugins` folder of its claude-plugins-official GitHub repository. It provides Eclipse JDT.LS, a language server for Java, and `.java` is the extension it supports.

The developer first looks at the Java installation on the machine. Suppose it is version 17 but only a JRE (Java Runtime Environment). The version number is high enough, yet the setup still falls short, because jdtls-lsp asks for a JDK (Java Development Kit) at Java 17 or later. The developer installs a JDK that meets this before going on.

Next comes the language server. On macOS the documented route is Homebrew:

```bash
brew install jdtls
```

Wanting to read more about the server, the developer follows the two links in the plugin's README. One leads to the Eclipse JDT.LS project on GitHub, eclipse-jdtls/eclipse.jdt.ls. The other leads to redhat-developer/vscode-java, the VSCode Java Extension, which according to the README also uses JDT.LS.